The Company Overview of an initiation report, as defined by the initiating-coverage skill's quality checklist in Anthropic's anthropics/financial-services repository, runs 6-12 pages and has five required components. They are the company description, history and milestones, management bios, products/services detail, and the competitive landscape. The management bios cover 3-4 executives, at 300-400 words for each one.